A SUSAR, or Suspected Unexpected Serious Adverse Reaction, is defined in Anthropic's clinical-trial-protocol skill as an event that is serious, unexpected and related to the study intervention. All three qualities must be present. SUSARs receive expedited reporting: the sponsor reports them to FDA within regulatory timeframes, and investigators at all study sites are notified of them.